The AWS CLI route for requesting zero data retention (ZDR) on Amazon Bedrock fits the case where the requester and the admin who accepts Anthropic's terms are different people. Run these two commands:

```bash
aws iam enable-outbound-web-identity-federation

aws bedrock start-trusted-access-program-account-application \
  --program-identifier anthropic-zdr-platform \
  --region us-east-1
```

Insert the returned `applicationToken` into the link below and pass it to the admin as a secret:

```text
https://portal.anthropic.com/partner-login/aws#applicationToken=<application token>
```

Include the AWS account ID, the organization to sign in to, and the instructions for linking the account and accepting the terms.